`hosting/Dockerfile` in the Claude Cookbook recipe "Hosting your agent" assembles the image for a Python Claude Agent SDK research agent. It sets the working directory to `/app`, installs the Python dependencies with pip, copies in the agent and utility packages plus three hosting files, and marks the entrypoint script executable.

```dockerfile
WORKDIR /app
COPY hosting/requirements.txt ./hosting/requirements.txt
RUN pip install --no-cache-dir -r hosting/requirements.txt
COPY research_agent/ ./research_agent/
COPY utils/ ./utils/
COPY hosting/server.py hosting/run_once.py hosting/entrypoint.sh ./hosting/
RUN chmod +x hosting/entrypoint.sh && touch hosting/__init__.py
```